**A stolen authorization code, with and without PKCE**

The PKCE guide in the Zoom plugin, a partner-built plugin in Anthropic's knowledge-work-plugins repository, compares what happens when an attacker intercepts a Zoom OAuth authorization code. PKCE (Proof Key for Code Exchange) adds a random secret, the `code_verifier`, which the app keeps, and a value derived from it, the `code_challenge`, which the app sends to Zoom during authorization.

| Stage | Without PKCE | With PKCE |
|---|---|---|
| Attacker attempts the exchange | Uses the `client_secret` | Is asked by Zoom for the `code_verifier` |
| Result of the attempt | Receives `access_token` and `refresh_token` | Fails, lacking the original verifier |
| Final outcome | Attacker has full account access | Legitimate app exchanges with the correct verifier and gets the tokens |

The difference comes down to one field in the token request. When the real app's callback receives `code`, it fetches the verifier that it stored earlier and POSTs a form-encoded body to `https://zoom.us/oauth/token` with `grant_type=authorization_code`, `code`, `redirect_uri` and `code_verifier`. That last field is the proof of possession, and an attacker holding only the code cannot supply it.

How the challenge is derived also affects the strength of the protection. According to the guide, Zoom accepts two `code_challenge_method` values. With `S256`, the challenge is a SHA256 hash of the verifier; the guide recommends it and lists it as supported by all OAuth 2.0 servers. With `plain`, the verifier is sent as-is with no hash, which the guide rates as weaker and marks as legacy support only. Its instruction is to always use `S256` and avoid `plain`.